**Is it true there's only one place in the Claude for Manufacturing plugin where work crosses from one area to another?**

That matches how the `supplier-escape-to-alternate-source` skill describes it. Its list of reference files calls the contract file `shared/contracts/supplier-caused-flag.md` "The only cross-area handoff in the plugin." The flag links quality to sourcing: `root-cause-capa` raises it when root cause is established against a supplier, and `supplier-quote-request` checks the approval gate before acting, since the flag carries its own `approval_state`. According to the skill, this handoff essentially never happens automatically today, because quality and purchasing live in different systems and departments.